**Q: Yesterday I stripped a plugin from our Bundles, and this morning it's back. What order should a Claude Tag plugin removal follow?**

Check your pipeline first. If it still sends a list containing the plugin, it adds the plugin back. With the Claude Tag API (beta, Claude Enterprise organizations only), work in this order:

1. Take the plugin out of any list that your pipeline sends.
2. List your Bundles, read each one's plugins, and note which hold it.
3. Remove it from each of those Bundles.
4. For a Bundle that the API refuses to change, remove it in claude.ai.
5. In claude.ai, clear the other attachment points, such as all of Slack, a workspace, or a channel.

Even with the plugin removed everywhere, a Slack session that's already running might keep it.